Reframing a video for Shorts and Reels, trimming it down, or adding text, an image or an existing audio track are edits that can be requested from Claude. Afterwards the user either streams the result or asks for it as an MP4 export. These edits are listed among the key capabilities of the VideoDB connector in the Claude marketplace.